**Q: Before I recommend this to my design students, I want to know who's behind it. Did Anthropic write "AI Fluency for creative work" entirely in-house?**

No, it was a partnership. Anthropic wrote and developed the Claude Academy course "AI Fluency for creative work" together with two professors: Rick Dakan, from Ringling College of Art and Design, and Joseph Feller, from University College Cork. Dakan and Feller created the AI Fluency Framework, and the course is based on that framework, so your students would be learning from material developed with the framework's own creators.